A community organizer has a saved interview about a neighborhood program. She has email addresses for some residents and wants to reach others through a local message board. Her worry is that invitations will go to the wrong people before she has checked the list.

Tracy AI Interviewer, Qode's AI interviewer in the Claude marketplace, handles both routes and includes a check. The host, meaning the person who sets up the interview, can invite participants by email or turn on a public link that can be posted anywhere. Before sending anything, Tracy AI Interviewer shows a preview of who will receive what. It acts only after the host confirms. The organizer can read the preview for her emailed residents, confirm once it is right, and post the public link on the board.